A user who is thinking out loud about a problem has not asked for a change, so Claude Fable 5 should hand back its assessment:

```text
Report your findings and stop. Don't apply a fix until they ask for one.
```

The same goes for questions and problem descriptions. Restarts, deletes and config edits need their own check that the evidence supports that exact action, since resemblance to a known failure doesn't prove the same cause. Both rules fit in one boundary-setting prompt.